Volunteers upload bird sightings to a citizen-science site, and an agent flags the unlikely ones each week. Lately the same records are flagged one week and accepted the next, and the maintainer doesn't know whether that justifies paying to see the agent's plan.

It does. The agent uses dynamic workflows on Claude Managed Agents (beta), writing a new workflow for every run, and three situations call for reading it. One is results that differ from run to run, as here. Another is a phase that is open while no thread is created. The third is the first run after a change to the agent's system prompt.

Reading means asking the agent in a `user.message` to print the workflow once the work is done. That is a paid turn, and the printout is the agent's copy. Merely following a run or reporting its result or cost needs no such read.